**I thought every Slack DM with Claude runs on my personal account. So a group DM with two coworkers does too, right?**

That holds for one-to-one DMs, but a group DM follows other rules. When Claude Tag (Claude working in your Slack workspace) is used in a group DM, Claude relies on the access that an admin set for the workspace and the organization, and the organization is billed for the work. Group DMs are meant for shared work among a few people who don't want to create a channel. A typical request looks like this:

```text
@Claude draft a rollout checklist for the pricing page change.
```

A one-to-one DM is the kind that runs on your own claude.ai account with your own connectors.